A cloud architect whose company already runs everything on AWS is deciding how to add a language model to internal applications. Armanino, the large US accounting firm, faced a similar starting point, and Anthropic's case study explains its choice. Armanino picked Claude on Amazon Bedrock, where it compared the models on offer and deployed its AI applications. The reason Bedrock fit was existing infrastructure: the firm had already built its modern serverless architecture on AWS, so deploying AI applications on Bedrock was a natural step. The architect can read it as a case where prior investment in AWS pointed the firm toward Bedrock.